How people use coding agents, and how they use standardized skills to pass the learnings of the most prolific people on to everyone, account for many of the challenges that appear under a tight deadline. These challenges come into view when a constraint like delivery in 3 to 5x less time is set. That observation belongs to DoorDash co-founder Andy Fang, who shared it with Claude Code's creator, Boris Cherny, in their Office Hours conversation.